**I read that an Anthropic lawyer gets a finished legal brief out of Claude just by uploading a product roadmap. True?**

The upload is real, but the result is a first draft. In Anthropic's December 8, 2025 article "How Anthropic's legal team cut review times from days to hours with Claude," Associate General Counsel Mark Pike is described as able to upload a product roadmap into a Claude project, invoke his skill, and get a first draft in his own voice. That skill, a reusable file of instructions for Claude, came from having Claude analyze ten of his recent memos. The same article warns that AI can still hallucinate and advises using it for first passes, triage and drafting, not final judgment.